The Timing section ends the direct query output of the policy-monitor skill in the privacy-legal plugin (anthropics/claude-for-legal), which checks a proposed practice against the privacy policy. Its wording depends on the severity of the gaps found. If any gap is REQUIRED, it reads "Policy update should happen before this goes live." If the gaps are ADVISABLE, it reads "Can proceed; update at next policy refresh."